The warm-up succeeded, its `usage` block reported a write under `cache_creation_input_tokens`, and still the first real Claude API request did not read the prompt cache. One candidate cause is easy to overlook. Suppose the `max_tokens: 0` warm-up differed from live traffic, which in Python sends:

```python
thinking={"type": "adaptive"},
output_config={"effort": "high"},
```

A warm-up with other values for either line may have produced a separate cache entry, since the API renders both settings into the prompt. The write was then charged without helping any user. The parameters to inspect are `thinking` and `effort`.